No transcripts are read by the session that proposes changes while a Claude app is improved round by round in an eval hillclimb. That session still may need to produce a page of results, so it hands the assembly to a script. If the page quotes a transcript line at all, the line must be one already quoted in `change.md`, the write-up of a round's change. Those two requirements apply to any extra hillclimb results page created in addition to `report.html`.